# Policy review: a wildcard deny list on Claude Platform on AWS

A pull request aims to stop an IAM role from changing skills, agents or sessions on Claude Platform on AWS, where each API route is authorized by an AWS IAM action. It proposes denying two wildcards:

```text
aws-external-anthropic:Create*
aws-external-anthropic:Delete*
```

**Comment 1: skill versions remain writable.** Both `POST /v1/skills/{id}/versions` and `DELETE /v1/skills/{id}/versions/{version}` are authorized by `UpdateSkill`. Neither wildcard matches that name, so this deny does not stop the role from adding or removing versions. Closing `/v1/skills` to writes takes `CreateSkill`, `UpdateSkill` and `DeleteSkill`.

**Comment 2: agents have no hard delete.** An agent can only be archived, and `ArchiveAgent` falls outside `Delete*`. The complete set for `/v1/agents` is `CreateAgent`, `UpdateAgent` and `ArchiveAgent`.

**Comment 3: existing sessions stay open.** `UpdateSession` authorizes `POST /v1/sessions/{id}` and all writes to a session's events, resources and threads. Adding `Archive*` to the list would not change that: sending events, adding or deleting resources and archiving threads would all remain possible. Four session actions must be denied.

**Requested change.** Deny the actions by name:

```text
aws-external-anthropic:CreateSkill
aws-external-anthropic:UpdateSkill
aws-external-anthropic:DeleteSkill
aws-external-anthropic:CreateAgent
aws-external-anthropic:UpdateAgent
aws-external-anthropic:ArchiveAgent
aws-external-anthropic:CreateSession
aws-external-anthropic:UpdateSession
aws-external-anthropic:ArchiveSession
aws-external-anthropic:DeleteSession
```

**Comment 4: one path is left.** This list blocks every write route under `/v1/skills`, `/v1/agents` and `/v1/sessions`. If the role holds `ProcessEnvironmentWork`, the action used by self-hosted environment workers, it can still stop a session running in a self-hosted environment. Please check whether the role has that action.